**Q: A coworker gave me a Claude gift subscription a while back. I assumed gifted plans are a cut-down trial version. Which features am I missing?**

None. A Claude gift subscription that was purchased while gifts were still on sale includes full access to all features of the selected plan. What you get depends on which plan your coworker chose when buying the gift, and you receive everything that plan includes. New gift subscriptions can't be purchased at the moment, but that doesn't reduce what an earlier gift covers. Keep in mind that a previously purchased gift expires 365 days after its purchase date.